**Planning a successful launch of agents on a team**

Planning a successful launch of AI agents in an organization is helped by knowing where the team stands today. That knowledge comes from candidly assessing the team's readiness first and only then bringing agents into its work, a way of working known as multiplayer AI. This advice to assess honestly before launching comes from Claude Academy, in the organizational checklist lesson of its course "Building Effective Human-Agent Teams."